Sam, a solo developer, is building a Claude agent for an events company. It edits a schedule file, clicks through a venue's website, calls a ticketing API and drafts announcements. Sam agrees the agent should check its work but is unsure what checking looks like for such different jobs.

Environment inspection, which means letting Claude observe the results of its actions, has a practical form for each one. For the schedule, Claude reads the file's contents before making modifications. On the venue site, it takes screenshots after UI interactions. For ticketing, it checks API responses for the data it expected. For announcements, it validates the generated content against the requirements. Sam's part is to supply tools that make these observations possible and instructions, for example in the system prompt, that tell Claude to perform them.